What has to be edited in a first-party Claude API integration before it can target Claude Platform on AWS? Request and response formats need no rework, as the same Claude API (`/v1/{endpoint}`) is served on both, although certain platform features are not the same. You point the integration at a different base URL and swap the way it authenticates. Inference and resource requests also gain a header, `anthropic-workspace-id`.